A freelance developer with limited time is trying to decide whether to invest in packaged instructions for his coding agent, a server connection to his tools, or memory, assuming one will replace the others.

Andrew Qu, Chief of Software at Vercel, does not think skills, MCP and memory are replacements for each other. In his view they all ladder up into providing more context for coding agents, so people can work faster with tools they already know. Vercel's own packaging reflects that. It ships a Vercel plugin for Claude Code that combines three things: the Vercel MCP, skills for Vercel's libraries and platform, and built-in sub agents. If the developer works on Vercel, that plugin brings those pieces together.